**Locating a Claude Code conversation and its subagent records on disk**

To read what happened in a Claude Code session, including each message, tool call, and tool result along with the system prompt, tool definitions, and request parameters, open `<session>.jsonl` inside `~/.claude/projects/<project>/`. Work done by subagents is logged in the same format but in a separate place, and those logs are deleted along with the main transcript once it ages past `cleanupPeriodDays`, the retention setting. Their folder is `projects/<project>/<session>/subagents/`.